"Company X is tracking [ahead/behind/on] plan..." is the pattern for a one-paragraph executive summary of a portfolio company's results. After that paragraph come a KPI table comparing actual, budget and prior-period figures, the red and yellow variance flags with their context, the status of covenant compliance where that applies, and questions for management. This five-part output is specified by portfolio-monitoring, a skill in the anthropics/financial-services repository.